`ToolResultBlockParam` in the Anthropic Python SDK carries a custom tool's `search_result` blocks back to Claude through the Messages API. It goes in a user message placed after Claude's own turn, and a second call returns the cited answer when citations are enabled. The `tool_use` block is not always first in `response.content`, so the code iterates to find it.

```python
tool_use = next((block for block in response.content if block.type == "tool_use"), None)
if tool_use is not None:
    tool_result = search_knowledge_base(tool_use.input["query"])  # list of search_result blocks
    messages.append({"role": "assistant", "content": response.content})
    messages.append({"role": "user", "content": [
        ToolResultBlockParam(type="tool_result", tool_use_id=tool_use.id, content=tool_result)
    ]})
    final_response = client.messages.create(
        model="claude-opus-5", max_tokens=1024, messages=messages
    )
```